**Status 401 when listing Claude Academy enrollments**

A 401 from `GET /v1/organizations/academy/enrollments`, the Admin API endpoint on Claude Platform that lists members' Claude Academy course enrollments, points to the API key. It has three possible causes: the key isn't an Enterprise Admin API key, the key was disabled or deleted, or the request carried only part of it. Resend the request with the complete value of an active Enterprise Admin API key. Console Admin API keys and Developer API keys both fail on this endpoint.